**Q: My friend on Pro has a newer-looking side panel in Claude in Chrome that matches Cowork. At work we're on Enterprise and mine still looks like the old one. Is there a setting I'm missing?**

The change has to be made for your organization. On Enterprise plans, the side panel runs as a Claude Cowork session only after an owner or admin has enabled two things: Claude in Chrome and Cowork in the cloud. Both are required.

Until they are enabled, the side panel uses the classic experience, which matches what you're describing. If you don't see the Cowork side panel, contact your admin and ask about those two settings.